# Troubleshooting a computer toolset driver (Anthropic TypeScript SDK)

These entries apply to subclasses of `BetaAbstractComputerToolset20260801`, the beta class that serves the `computer_toolset_20260801` desktop tools.

**The run hangs during a tool call.**
Check whether the tool calls `run` or `toolResult` internally. Either call, made from inside a tool, waits on itself. To reuse another tool, call its method directly, for example `this.left_click(ctx, ...)`.

**The API rejects a screenshot.**
The image is probably over the model's image limits. The SDK never resizes what the driver returns, so the driver has to produce an image that fits.

**Zoomed images show no more detail than the screenshot.**
The `zoom` tool may be cropping the scaled screenshot. Capture the region at display resolution instead.

**A tool's return value has the wrong shape.**
Both `screenshot` and `zoom` return a `BetaScreenshotResult`, such as `{ data: await this.backend.pngBase64() }`, where `pngBase64()` is a method on your own backend. `cursor_position` returns a `BetaComputerCursorPositionResult`. All remaining tools return either nothing or a single line of text for the model.

**A host name or session token reached the model.**
Whenever a tool throws, whether a `ToolError` from `@anthropic-ai/sdk/helpers/beta/toolsets` or any other exception, the model reads the text unredacted and the run continues. An exception's message can carry screen content, a host name or a session token, so limit error text to fixed phrases:

```ts
try {
  await this.backend.type(input.text);
} catch {
  throw new ToolError('Typing failed.');
}
```

**The run stopped with an exception instead of continuing.**
Look for a `ToolsetUsageError`. It marks a mistake in your code or options, and unlike other tool errors it propagates and ends the run.